**Batched requests that never reached the model**

A request in a Claude Message Batch can be left unsent because the batch was stopped or ran out of time, and in both cases it costs nothing. When the batch hits its 24-hour expiration while the request is still waiting, the Message Batches API gives it the result type `expired`. When the user cancels the batch before the request's turn comes, the result type is `canceled`.